**First `ant` command works in GitHub Actions, second is rejected**

*Weird one: my workflow authenticates to the Claude Admin API via federation env vars. Command one succeeds, command two fails with the same token file. Why?*

You are presenting a single-use token twice. With Workload Identity Federation flags or environment variables, every `ant` CLI command exchanges the identity token again. By default, Anthropic accepts an identity token that has a `jti` claim only once, and GitHub Actions tokens carry that claim. The second command presents the same token, so Anthropic rejects it.

Switch to a federation profile for any workload that runs more than one `ant` command. A profile caches the access token between commands, whereas flags and variables trigger a fresh exchange each time.